**When the Read tool returns a notebook, how can my app tell whether it got all the cells? And is there a way to know up front that a file can't be edited?**

Claude Agent SDK for TypeScript 0.3.346 added an optional field to the Read tool's output for each of these.

On notebook output, look for `part`, which contains `firstCell` and `totalCells`. It is set when `cells` holds only some of the notebook.

On file output, look for `notText`. It says why the Edit and Write tools would refuse the file.

Both fields are optional, so your code should handle Read results in which they are absent.